# Decision Guide: Which Zoom Video SDK Windows Sample to Open

Zoom's official Windows samples for the Video SDK each demonstrate a different capability. The samples reference in the Zoom plugin for Claude (`partner-built/zoom-plugin` in the `anthropics/knowledge-work-plugins` repository) sorts them into categories and recommends a starting order.

**Are you new to the SDK?** Begin with `VSDK_SkeletonDemo`. The reference recommends it for understanding the basic flow. From there it points to `VSDK_getRawVideo` or `VSDK_getRawAudio` based on your needs: the first captures raw video and the second captures raw audio.

**Do you need recording or streaming?** The "Recording & Streaming" category holds two samples. `VSDK_CloudRecording` covers Zoom cloud recording. `VSDK_RTMSDemo` is the other, and the reference gives its feature as "Real-time messaging service".

**Is the goal something more specialized?** Five samples sit under "Advanced Features":

| If you want | Open |
|---|---|
| Network quality statistics | `VSDK_ServiceQuality` |
| Live captions | `VSDK_TranscriptionAndTranslation` |
| Multiple video streams | `VSDK_MultiStreamVideo` |
| A device preview before join | `VSDK_PreviewCameraAndMicrophone` |
| Custom share processing | `VSDK_ShareScreenPreprocessorDemo` |

Suppose a developer who has never used the Zoom Video SDK wants an app that shows captions and records sessions to the cloud. The skeleton demo comes first under the reference's recommendation. The two feature-specific samples then come from different categories: `VSDK_TranscriptionAndTranslation` from "Advanced Features" for the captions, and `VSDK_CloudRecording` from "Recording & Streaming" for the recording.